**Scope of the Strict sandbox mode toggle**

The **Strict sandbox mode** toggle in the Claude desktop app is not a per-project switch. Turning it off changes your user settings, and those apply across all your projects. The companion edit, removing `"allowUnsandboxedCommands": false` from the `sandbox` object in settings files, can reach other people: commit that removal to `.claude/settings.json` and it applies to your teammates too. These are the two steps that let Claude Code Desktop on macOS build and run an app in the iOS Simulator pane (public beta), and they also let Claude retry shell commands outside the sandbox.